**Spec review prompt in Claude Code**

A spec review prompt is a review request you write yourself so that Claude Code checks finished work against your plan instead of hunting for bugs in general. It names the diff, the plan file and the kind of gaps to report, and it hands the job to a subagent, a helper that Claude delegates work to. For a rate limiter whose requirements are written in `SPEC.md`:

```text
use a subagent to review the rate limiter diff against SPEC.md, check every requirement is implemented and the listed edge cases have tests, report gaps that affect correctness and skip style
```